# Worked example: a developer running Claude Code on Amazon Bedrock

Priya uses Claude Code with Amazon Bedrock as the model provider. She hits a bug in Claude Code and works out what Anthropic will hear about it.

**Was an error report sent automatically?** No. Claude Code's error reporting is on only when four conditions hold together: the user signs in with a Claude Pro, Max, or Ultra subscription, the version is v2.1.198 or later, the connection goes directly to the Claude API, and the organization has no zero data retention or HIPAA agreement. Priya connects through Bedrock, so the direct-connection condition fails.

**What happens when she runs `/feedback`?** With a third-party provider such as Amazon Bedrock or Google Cloud's Agent Platform, the command saves the report as a local archive under `~/.claude/feedback-bundles/` and sends nothing to Anthropic. The same is true when no Anthropic credentials are configured. Known API key and token patterns are redacted before the archive is written. To get the report to Anthropic, Priya attaches the file to a support request or sends it to her Anthropic account representative.

**How is data encrypted at rest?** The model provider determines this. Amazon Bedrock applies AES-256 with AWS-managed keys and offers customer-managed keys via AWS KMS. On Google Cloud's Agent Platform, the keys would be Google-managed, with CMEK (customer-managed encryption keys) available.

**Where are Anthropic's API controls described?** Claude Code is built on Anthropic's APIs, and the compliance artifacts in the Anthropic Trust Center (trust.anthropic.com) cover API security controls such as logging procedures.